`anthropic-ingest`, `anthropic-read`, `anthropic-maintenance`, `anthropic-media-erasure` and `anthropic-verify` are inline policy names in Anthropic's Enterprise Frontier Safeguards (EFS) CloudFormation template for a customer-held Amazon S3 bucket. Each sits on the role that does the matching job, one policy per role, and holds that role's permissions. Who may assume the role is settled separately, by two trust statements that all five roles have: `AnthropicRolesAssumeWithExternalIdAndPurpose`, which allows `sts:AssumeRole`, and `AnthropicRolesNameTheirPurpose`, which allows `sts:SetSourceIdentity`.